A design sketch for a drone-survey flight planner shows a "clean handoff" step: when a pilot's session moves from Claude Sonnet 5.5 to Claude Opus 5.6, copy the chat into a new per-model log and delete Claude's reasoning from it.

That step should be cut. With preserved thinking, which governs the reuse of thinking blocks (Claude's reasoning from earlier turns), a switch in the middle of a conversation takes one change: the model ID, here `claude-sonnet-5-5` to `claude-opus-5-6`. The planner keeps a single history, sends all of it, and leaves every thinking block in place.

Deleting would do real damage, since Claude Opus 5.6 can read Claude Sonnet 5.5's blocks. Even for a model pair that can't share reasoning, the API drops unreadable blocks only for that request. A switch loses reasoning for good only when your own code removes it, and separate histories per model shouldn't be kept.